`ip_allowlist` and `compliance_settings` are two Admin API paths in the security and monitoring group of sensitive actions. A `POST` to the first replaces the Claude Console organization's IP allowlist, and a `POST` to the second turns the Compliance API on or off. Each affects how the organization is protected or monitored, so each needs an access token with the `org:admin` scope by default.

```
POST /v1/organizations/ip_allowlist
POST /v1/organizations/compliance_settings
```